**An S3 location mounted in a Bedrock session**

An Amazon S3 location mounted at `/mnt/outputs` as `read_write` appears in the example session that the Claude API's beta Archive Session endpoint returns for Managed Agents on Amazon Bedrock. Those two values are stored in `mount_path` and `mount_as`, while `s3_uri` and `region` give the location. The entry also has `is_output` (true in the example), `description`, `instructions`, `created_at`, `updated_at` and an `id` such as `sesrsc_011CZkZB2nPq8yVxKdE4wQ1b`. It lives in the session's `resources` array, and its type is `s3_mount`.